A wall once separated "people who can build" from "people with ideas worth building," and Anthropic says the models, systems and AI agents founders have in 2026 have dissolved it. Under the older division, ability defined the role: writing code fell to technical founders, while running business ops and closing deals fell to non-technical ones. This argument appears in "What it means to be a founder is changing," Chapter 02 of Anthropic's guide "The founder's playbook: Building an AI-native startup."